Calendar events, location data and spending patterns can supply the context needed to categorize an expense and apply compliance rules without an employee entering anything by hand. Brex built a spender experience on this approach, which Anthropic's case study says makes expense management nearly invisible to employees. The capability is powered by Claude and is called conversational expense submission.